Free tiers do not exist on the Claude API, and a newly opened account includes no free credits. Registration alone therefore gives a developer nothing to spend. The ways to begin are buying credits in the Claude Console (minimum $5 USD), claiming the monthly API credits included with a Claude Max, Ultra, or Team plan, or contacting sales about a trial when evaluating the API for enterprise use.